Traffic changes before enrollment does when a platform on Amazon Bedrock ends Enterprise Frontier Safeguards (EFS) for an end customer who has left it or lost approval. The project is dropped from their Claude requests first; once EFS is off, any request still naming it can get a 400 error. Storage and review of their retained requests then fall to Amazon. The second step reruns the enrollment command, `put-trusted-access-program-project-enrollment`, with the opt-in reversed:

```bash
aws bedrock put-trusted-access-program-project-enrollment \
  --program-identifier anthropic-efs \
  --project-identifier "$PROJECT_ID" \
  --opt-in disabled \
  --region us-east-1
```